An LLM-enhanced bot is the sample shape that the partner-built Zoom plugin's Team Chat sample comparison rates best when summarization or assistant behavior is wanted. LLM stands for large language model. The comparison, kept in Anthropic's knowledge-work-plugins repository, calls this shape a good reference for prompt assembly and response shaping. Its watch-out is stated this way: "Requires stricter latency and fallback design".